**Sandbox chart installs but refuses `helm upgrade` on GKE**

An operator of self-hosted Claude Managed Agents may see the sandbox chart install cleanly and then reject a subsequent `helm upgrade`. One known combination produces this outcome. The cluster runs Google Kubernetes Engine (GKE) 1.36.3-gke.1767000 or a later version, and the Helm client falls in the range from 4.0.0 through 4.1.0. On such clusters, use a Helm version outside that range.